A device study run under an Investigational Device Exemption (IDE) may be determined to be non-significant risk, in which case only abbreviated IDE requirements apply. The protocol then needs to give a justification, and the place designated for it is the Study Intervention Description, numbered 6.1.1, in the FDA Clinical Protocol Template that the anthropics/healthcare clinical-trial-protocol skill includes as an asset.